**Q: Biggest architecture call behind Anthropic's Slack analytics bot?**

By the account of Anthropic's data team in August 2026, the single most important architectural decision was to treat skill files as served content, refreshed continuously, instead of something shipped once and forgotten. Skill files are the markdown instructions that teach Claude how the team does a task. In Anthropic's deployment, the runtime of Claude Tag, the product underlying the Slack agent, mounts the data repo's `skills/` directory and re-reads it on every conversation. The files are just markdown on disk, and the agent reads them the same way it would read any project file.